**Design note: a receiver for Anthropic organization webhooks**

This note records four choices for a service that receives organization webhook events (beta, Claude API), such as `external_storage.failed`.

*Acknowledge before processing.* Anthropic allows 5 seconds for a response and accepts any `2xx` status. A different status, or no answer, is recorded as a failed attempt. The handler verifies the signature, saves the event, and returns `2xx`. A background worker then does the slow part, such as fetching the affected bucket.

*Remember event IDs.* One event may be delivered several times, always with the same `id`, which matches the `webhook-id` header. The service keeps the IDs it has handled. A repeat gets a `2xx` response and no second round of processing.

*Assume downtime loses data.* After a failed delivery, Anthropic tries again a few times within a few minutes and discards the event if none of those attempts succeeds. A short outage during a deploy can outlast that period, so the service cannot count on retries to fill the gap. A separate job reads the state of the organization's keys and buckets after each outage.

*Make the secret quick to change.* The signing secret is replaced with this request:

```http
POST /v1/organizations/webhooks/{webhook_endpoint_id}/regenerate_signing_secret
anthropic-beta: webhooks-2026-10-07
```

There is no overlap period, as the old secret stops working at once. Anthropic signs all subsequent deliveries with the new one, retries of older events among them. Given the short retry period, the service loads its secret from configuration that can be updated right after the request returns.